For a request to show up in a customer's user profile usage, whether you or the customer pays for it, the request has to identify that profile. In the Linked billing beta, you authenticate as your own operator service account and pass the profile ID on every request for that customer. Python SDK users set an argument such as `user_profile_id="uprof_01HV9Z"`, and the SDK turns it into the HTTP header `anthropic-user-profile-id`.